Rosa runs a small bakery and has started asking an AI chatbot to draft supplier emails and rework recipes. Some results are excellent and others are plainly wrong, and she cannot tell in advance which she will get. She wants organized material on the subject, because scattered tips from friends have not helped.

The AI Fluency collection on Claude Academy fits her need. Its purpose is to teach what AI is good at, where it breaks down, and how to work with it effectively. Rosa can open it at https://academy.claude.com/collections/ai-fluency and begin with the items under "Start here": "AI Fluency: Framework and foundations", "AI capabilities and limitations", and "Building effective human-agent teams", which is in beta. The group titled "Understand how AI behaves" then takes up narrower questions, such as why AI models hallucinate.